**As a controller, I dread the board asking where a number came from. If Rillet's agents prepare the reporting, can each figure be traced back?**

Yes, according to Rillet's Claude Marketplace listing, which says every number is traceable to the ledger. Rillet is an agentic ERP (enterprise resource planning system) powered by Claude, and the listing counts board-ready reporting among its capabilities. It describes three jobs the AI agents can do for such reporting. They produce financial statements, they investigate variances, and they explain what changed and why. The traceability claim covers the numbers in that work, tying them back to the company's ledger.